**Q: I assumed my MCP client downloads a template and does the string substitution itself. Is that how prompt variables work?**

No, the substitution happens on the server side. When an MCP (Model Context Protocol) client requests a specific prompt, it sends arguments along with the request. Those arguments are passed as keyword arguments to the server's prompt function, and that function uses them to customize the prompt content.

Take a server with a prompt named "format" that expects a `doc_id` parameter. In a Python client, the request is made with `await self.session().get_prompt(prompt_name, args)`, where `args` contains a `doc_id` entry. The value travels to the prompt function as its `doc_id` keyword argument and is interpolated into the prompt text. The client therefore receives messages that already contain the document ID.